**Q: We use a merge queue and Dependabot. How does the Claude Security pull request workflow treat those runs?**

It skips them, and skipped runs count as passing. The `claude-security` job in the Claude Security plugin's sample workflow has an `if` condition, marked to be kept, that skips merge queue (`merge_group`) runs and Dependabot's runs on branches of your repository:

```yaml
if: >-
  github.event_name != 'merge_group'
  && (github.actor != 'dependabot[bot]'
  || github.event.pull_request.head.repo.full_name != github.repository)
```

A repository with a merge queue also uncomments the `merge_group:` trigger under `on:`. The job is then skipped in the queue rather than scanning, since scanning in a merge queue is not supported.